**Trying to pick up my Claude Code session from my tablet, and the computer says "Unable to determine your organization for Remote Control eligibility." Is something wrong with my organization's setup?**

The message points at data on your side: the account information Claude Code has cached is stale or incomplete. Refreshing it takes one command in your shell on that computer:

```bash
claude auth login
```

Signing in again updates the cached account details. After that, try Remote Control again, the feature that lets claude.ai/code or the Claude mobile app continue a session running on your machine.